While tidying an old script, Hana spots a header line with a date in it and wonders whether it can go. The script reads who a Plugin is for in her university's Claude Enterprise organization, and it sends `anthropic-beta: ce-plugins-2026-09-01` with every call.

The script uses the Plugins API's List Plugin Installation Settings endpoint. That endpoint accepts the `anthropic-beta: ce-plugins-2026-09-01` header but does not require it. A request without the beta header must send `anthropic-version`, so Hana cannot simply delete the line and send neither. She replaces it:

```bash
curl https://api.anthropic.com/v1/organizations/plugins/$PLUGIN_ID/installation_settings \
    -H 'anthropic-version: 2026-10-21' \
    -H "Authorization: Bearer $ANTHROPIC_API_KEY"
```

Leaving the beta header in place would also have been accepted.